Error messages in Sign in with Claude (beta) each point to a fix. "Can't sign in to (app)" means the app limits who can sign in: switch accounts or contact the app's team. "(App) is in testing" admits only test users. "This link has expired or was already used" and "Invalid OAuth request" call for starting again from the app, and a recurring OAuth error goes to the app's team. For "Authorization failed" or "Couldn't verify your browser," retry once from the app, then contact Claude support. That support covers the Claude login and approval page; the app's team handles app accounts, data, and bills.